Calling Claude on Amazon Bedrock repeatedly, printing each reply, running tools when asked and stopping otherwise fits in a short `while True` loop in Python. The developer supplies the helpers it uses: `chat` (returning `parts`, `stop_reason` and `text`), `add_assistant_message`, `add_user_message`, `run_tools`, and a datetime tool schema named `get_current_datetime_schema`. Wrapped in a function that returns the history at the end, the loop becomes `run_conversation`:

```python
def run_conversation(messages):
    while True:
        result = chat(messages, tools=[get_current_datetime_schema])
        add_assistant_message(messages, result["parts"])
        print(result["text"])
        if result["stop_reason"] != "tool_use":
            break
        tool_result_parts = run_tools(result["parts"])
        add_user_message(messages, tool_result_parts)
    return messages
```